**Organization instructions**, **Organization Analytics connector**, **Analytics API**, and **Tenant usage keys** are four Claude for Government Config settings that can be set at the tenant and organization levels but not at either group level. The two group levels are tenant-wide group settings and organization group settings. Settings that only a tenant administrator can set are likewise unavailable for a group.